Before each regatta, a sailing club's tool asks Claude to update the Word file of race instructions. Mistakes in the underlying markup surface only when the race officer tries to open the file, long after the edit that caused them.

The remedy is to validate right after editing and to write that into the Agent Skill, the `SKILL.md` instructions that Claude reads for this task. Anthropic's example document editing Skill works on an unpacked document and orders the steps this way:

```markdown
1. Make your edits to `word/document.xml`
2. **Validate immediately**: `python ooxml/scripts/validate.py unpacked_dir/`
3. If validation fails:
   - Review the error message carefully
   - Fix the issues in the XML
   - Run validation again
```

A failure does not end the job. It sends Claude to the error message, then to the XML, and then back to the validator. This validation loop catches errors early.